**`first_id`, `last_id` and `has_more` in List Models**

`first_id`, `last_id` and `has_more` are the three pagination fields at the top level of the Claude API's List Models response (`GET /v1/models`), next to the `data` array of models. Both `first_id` and `last_id` are a string or null, and they hold the first and last IDs in `data`. The boolean `has_more` reports whether more results exist in the requested page direction. The shape below uses placeholder IDs and shortens the model object:

```json
{
  "data": [
    {
      "id": "claude-opus-5-5",
      "type": "model"
    }
  ],
  "first_id": "first_id",
  "has_more": true,
  "last_id": "last_id"
}
```